An email client turns each incoming message into a three-word folder suggestion. The developer sees no need for Claude to deliberate over such a small job, and his workaround is a system prompt line reading "answer instantly."

The Messages API has a real switch. Thinking, Claude's reasoning before an answer, is on by default, and a request turns it off through the `thinking` field. In the Python SDK, this argument goes to `client.messages.create`:

```python
thinking={"type": "disabled"},
```

The value works only on models that accept `disabled`, and just a few models do, so he has to confirm that his model is among them. Lowering effort, the control over how readily and deeply Claude thinks, is the better first step. Managed Agents offers no such switch, because thinking is always on there.